**Getting both a reason and a verdict from an LLM judge**

Scoring the answers of a retrieval augmented generation pipeline calls for a pass or fail result, and a written reason shows why each answer received it. The Claude Cookbook's guide on the topic (July 2, 2024) obtained both from Claude 3.5 Sonnet, which checked every Generated Answer against its Correct Answer. A failing verdict had this XML shape:

```xml
<content>
<explanation>The Generated Answer is incorrect. ...</explanation>
<is_correct>false</is_correct>
</content>
```

The reasoning sat in `explanation`, the true-or-false result in `is_correct`, and both inside `content`.